**Q: I run a Telegram channel and would like Claude to help me write and post to it through a bot. Is there a plugin for that, and where would I begin?**

Yes. The Claude marketplace lists a plugin called MakeBox Telegram Bot MCP, made by MakeBox AI. Its listing describes its purpose as connecting Telegram bots to Claude "for safe drafting and publishing." The starting point that the listing gives is tg.makebox.ai, where you set up your bot and your plan. The plugin itself is added through the "Add to Claude" button on its marketplace page, and one of its parts, Makebox Telegram, connects to that same tg.makebox.ai address.